The Claude Code ROI guide in the anthropics/claude-code-monitoring-guide repository warns that its metrics and examples are generated from limited sample data and hypothetical scenarios. It notes that development workflows vary significantly across team practices, project types, developer experience and organizational culture. The guide says each organization should define what productivity means in its own context, because Claude Code provides the measurement tools while interpretation depends on the team's goals and workflows.